# How to add Linear, Notion or Sentry as a managed MCP server in Claude Desktop

A managed MCP server is a Model Context Protocol server that an administrator configures for the organization's Claude Desktop users. Linear, Notion and Sentry all let Claude Desktop register itself as an OAuth client, so you register nothing with these providers.

1. In the Enterprise Admin Console (claude.ai → **Organization settings**), open **Connectors** under **Desktop 3P**.
2. Choose **Add → Blank** and select the **Streamable HTTP** transport.
3. Enter the server's URL:
   - Linear: `https://mcp.linear.app/mcp`
   - Notion: `https://mcp.notion.com/mcp`
   - Sentry: `https://mcp.sentry.dev/mcp`
4. Set **OAuth** to **Auto-register (dynamic client registration)**.

## What users do next

Each user without a stored token opens **Plugins**, finds the server under **From your organization**, and clicks **Add**. The browser doesn't open until that click, and the user then has 30 minutes to finish signing in. Versions before Claude Desktop 20.3155.0 differ: the button is **Connect**, under **Plugins > Your plugins > Show all**, and the limit is 120 seconds. Once a token is stored, the server connects when the app launches. If you start a sign-in from a test in the in-app configuration window, finish it within 120 seconds, whatever the version.

## Where the sign-in returns

By default, the browser hands the result back to Claude Desktop at this redirect URI:

```text
http://127.0.0.1:53280/callback
```

When port `53280` is in use, or Windows reserves it, Claude Desktop 20.24353.0 or later registers its own client with a different port. If you also add a server whose authorization server you run and where clients register themselves, allow the redirect URI there and permit any port of `127.0.0.1`.